**Trading capability for speed and cost**

Applications differ in how much intelligence they need and how many tokens they can afford. A developer who wants quicker, cheaper responses and accepts less capability controls that tradeoff on Claude Platform with the effort parameter. If nothing is set, Claude Sonnet 5 runs at `high`, a middle ground between tokens used and intelligence that suits most use cases. Claude Sonnet 4.6 has that same `high` default.